**Review comments on a rollout plan for Claude for Microsoft 365 in Claude for Government**

The plan under review deploys Claude for Microsoft 365, the Office add-in for Excel, Word, and PowerPoint that is in early access in Claude for Government.

```text
1. The host has two names. Download the manifest from whichever is handy.
2. Open the telemetry collector and connectors to the server network only.
3. Tell staff the add-in can only read their files.
4. Find the add-in in the admin center under "Claude for Microsoft 365".
```

**Step 1.** Change this. The manifest is the XML file that tells Office where to load the add-in from, and the add-in's identity follows the host name in the download address. Two files downloaded under the two names install as two separate add-ins. Name one host name in the plan and always download from it.

**Step 2.** The traffic comes from users' devices. When a **Telemetry endpoint** is set, the pane on each device sends telemetry directly to that collector, and the pane connects directly to each connector that applies to Claude for Microsoft 365. The collector and every such connector must be reachable from users' networks. They must also accept cross-origin requests from the Claude for Government host, which is the add-in's origin. The plan should list that setting.

**Step 3.** This is inaccurate. The manifest asks Office for permission to both read and change the open document, and Claude relies on that to edit the file the user is working in.

**Step 4.** Correct the name. The Microsoft 365 admin center and Office show the add-in as **Claude for Government**. Users look for a ribbon button labeled **Claude**.